Postponing a decision about your app's addresses has a price in Sign in with Claude (beta). Changes made later can send the OAuth app to review and restrict who signs in, and a late redirect URI has to be on a proven domain, one that you've shown you control. So before publishing, make sure that the homepage's hostname won't change and that no redirect URI is missing. Apps with a back end, registered as confidential clients, need one more thing ready: client authentication.